A school district's systems analyst is registering Claude's desktop app with the identity provider so that teachers can sign in to the model gateway through their normal browser. The registration form asks where to send users after sign-in, and she does not know what to enter.

In Claude Desktop on 3P, the third-party deployment, that flow corresponds to `inferenceGatewayOidcAuthFlow` set to `browser`, the default, which runs the sign-in in the system browser. She registers this redirect URI with the identity provider:

```
http://127.0.0.1:<port>/callback
```

For Microsoft Entra, the URI to register has no port:

```
http://127.0.0.1/callback
```

The `inferenceGatewayOidcAuthFlow` key is deprecated in favor of `inferenceIdpAuthFlow` with `inferenceIdpOidc`, once every desktop in the fleet reads them, but it keeps working with no end date set.